Is legacy usage and cost reporting offered on the platform you run Claude on? That question, along with how the two legacy endpoints `usage_report` and `cost_report` work, is answered on one Claude Platform page. Keep in mind that these endpoints are called with curl and are missing from the SDKs. The page to read is Usage & Cost Reports (legacy): `https://platform.claude.com/docs/en/manage-claude/usage-cost-api.md`.